More than 2 years is the threshold that sends a project back to the ideation stage. When assumptions rated 5 on a 1-5 risk scale lie beyond that horizon, the researcher goes back to Skill 1 and reframes the idea instead of moving on to impact assessment. This rule answers the question "Is your risk profile acceptable?" at the checkpoint closing Phase 3 (Risk Analysis) of the Skill 9 workflow in the scientific-problem-selection skill of Anthropic's Bio-Research plugin.